**How to point Claude Code's `/login` at your cloud gateway**

An administrator can send Claude Code users to the organization's cloud gateway, where they sign in instead of using a first-party login, without anyone typing the gateway's address.

1. Choose a managed source on the machine. Claude Code reads `forceLoginGatewayUrl` from `managed-settings.json`, the macOS plist, the Windows HKLM registry, or a policy helper. Avoid the per-user HKCU registry and server-managed settings, because the key is ignored in both. If a machine has none of the managed sources, Claude Code v2.1.295 or later also reads the key from user settings (`~/.claude/settings.json`).

2. Write the address as a string holding the full URL, scheme included. The key is unset by default, so nothing is filled in for you.

3. Add `forceLoginMethod` with the value `"gateway"`. Either key in a managed source on the machine makes `/login` skip the login-method picker and open on the Cloud gateway screen. Set both so that the screen connects.

```json
{
  "forceLoginMethod": "gateway",
  "forceLoginGatewayUrl": "https://claude-gateway.example.com"
}
```

4. Run `/login` on a test machine. The Cloud gateway screen should display your URL and connect when you press Enter. It offers no URL field, so a person can't supply a missing address by hand. When `forceLoginGatewayUrl` is absent, the screen tells them to contact their IT administrator.

A typo does limited damage. If the value isn't a valid URL, the sign-in screen reports it, and Claude Code still applies everything else in the managed settings file.